# Side by side: customizing Claude's Sales and Marketing plugins

Anthropic publishes pre-built plugins for Claude, each a package of skills and connectors for one role. Their skills start as generic templates. Customizing a plugin rewrites those templates using a team's tools, standards, and reference material. The Sales and Marketing plugins show how the inputs differ by role.

| | Sales plugin | Marketing plugin |
|---|---|---|
| Connect | A CRM (like HubSpot or Salesforce) and a call-recording tool | A CMS and analytics |
| Share | Qualification framework, deal stages, competitive positioning | Audience segments, channel mix, style guide |
| Reference | Proposals and outreach that landed well | Brand guidelines and past campaigns that performed |

With those inputs in place, four skills behave differently.

- `/call-prep`, in the Sales plugin, produces briefs that use the team's qualification framework and recent call context.
- `/forecast`, also in Sales, weights the pipeline by the team's stage probabilities.
- `/campaign-plan`, in the Marketing plugin, builds briefs for the team's audiences and channels.
- `/draft-content`, also in Marketing, writes in the team's voice for the team's formats.

In both plugins the reference row consists of finished work that succeeded, which gives Claude real patterns to write into the skills.

A single session may leave some template text untouched. To find it in either plugin, start another customize session and ask Claude, "what placeholders are left in this plugin?"